# Troubleshooting: a subagent will not resume in the Claude Agent SDK

These checks apply to Python and TypeScript applications that run a subagent (a separate agent instance invoked through the Agent tool) in one `query()` call and try to continue it in a second.

**No agent ID was captured.** A completed subagent normally reports its ID as `agentId: <id>` in a text block of the Agent tool result. Check which agent did the work. `Explore` and `Plan`, two built-in agents, can leave the ID out. Delegate to `general-purpose` or to an agent you define yourself whenever a resume is planned.

**The second query cannot reach the earlier work.** Look for the `resume` option. Without it the call follows the default and starts a new session, and an agent ID in the prompt is not enough, because access to the subagent's transcript requires resuming the session that produced it.

**The second query omits the custom agent.** A custom agent's definition has to be passed in the `agents` parameter on both calls, and it has to be the same definition. Keeping it in one shared variable avoids drift:

```typescript
options: { allowedTools: ["Read", "Grep", "Glob", "Agent"], agents, resume: sessionId }
```

**The program exits before the second query.** After a single-shot `query()` yields an error result, it throws in TypeScript and raises in Python. Put the first loop inside try/catch or try/except. Any session ID and agent ID in the stream were captured by the loop before the exception, so the code after the handler can test whether both are set and resume if they are.